**Reviewing a PR for our Claude Enterprise MCP tunnel. It adds `NO_PROXY` so calls to internal MCP servers skip the corporate proxy. Needed?**

No, you can drop it. Only connections to Anthropic use the forward proxy, so no `NO_PROXY` list is required.

While you have the PR open, check it against the remaining rules. `HTTPS_PROXY` must be set on two components of the tunnel stack, the setup component and the tunnel client. The address has to start with `http://`, despite the variable's name. `HTTP_PROXY` should not be set at all. A correct value looks like this:

```yaml
HTTPS_PROXY: http://proxy.example.corp:3128
```